Code intelligence and analysis for Ruby in Claude Code come from a Ruby language server plugin. Anthropic keeps it in the GitHub repository anthropics/claude-plugins-official, which also hosts the `claude-plugins-official` marketplace for Claude Code. The folder to look in is `plugins/ruby-lsp`, and the plugin's name is ruby-lsp.